Creating or updating a person or organization, an opportunity, or a pipeline stage in a customer relationship management (CRM) system matches three tool names: `create_or_update_person_organization`, `create_or_update_opportunity` and `create_or_update_pipeline_stage`. A fourth, `analyze_before_create_or_update`, appears alongside them. All four are in the tool list that the Claude marketplace on claude.com shows for the Day AI Connector, which gives Claude direct access to customer data in Day AI.